**Claude's last turn was ordinary text. May I tack a `role: "system"` entry on directly behind it?**

Not behind plain assistant text. In the Claude API, a mid-conversation system message (a system-role entry inside `messages`) has only two valid predecessors: a user message, or an `assistant` message that ends in server-tool use. An assistant turn that ends in ordinary text is neither, so place the instruction after the next user message instead. Opening the conversation with one is also ruled out, because it cannot be `messages[0]`.

Two more conditions apply. The entry must be the last item in `messages` or have an `assistant` turn after it, and the model must support the feature, since unsupported models return a 400.